A smaller dataset, faster computation and fewer noisy genes are the three gains expected from dropping genes that appear in only a few cells of a single-cell RNA-seq experiment. That list of benefits is given by the scverse quality control guidelines bundled with the single-cell-rna-qc skill, which Anthropic publishes in the bio-research plugin of its knowledge-work-plugins GitHub repository. The step they describe is gene filtering, run once low-quality cells are gone, at the possible cost of very rare markers.